**Using your own output style when you work remotely in Claude Code**

If you want a custom style rather than a built-in one, you can't select it from the mobile app or web over Remote Control. Two options remain. When the session has a terminal of its own, type `/output-style <style>` there, with your style's name in place of `<style>`. You can also edit the project's `.claude/settings.local.json` and give the style as the value of the key named `outputStyle`.